**Testing the strength of a demand**

A demand is weak if the recipient doesn't think the sender will sue, according to a litigation skill published by Anthropic. Three inquiries test that strength before drafting. One identifies the sender's negotiating power: contractual rights, or leverage that is factual, reputational or commercial. Another settles the response to a refusal, such as litigating, going public or taking a smaller outcome. The last estimates the recipient's BATNA, meaning its likely best alternative. These form the leverage and BATNA question in the strategic block of `/demand-intake`, a skill in the claude-for-legal repository.